An inventory-analysis tool uses Claude Opus 5.5 in Microsoft Foundry through a deployment hosted on Azure. The team now wants code execution, which Foundry supports only for deployments hosted on Anthropic.

Foundry has two hosting options: Hosted on Azure and Hosted on Anthropic. Claude Opus 5.5 is offered in both. Moving between them, in either direction, takes three steps:

1. Create a new deployment of the model's other hosting version.
2. Update the application to pass the new deployment name in the `model` parameter.
3. Delete the old deployment once traffic has moved.

In Python, with an existing `AnthropicFoundry` client and an example custom deployment name, step 2 looks like this:

```python
message = client.messages.create(
    model="inventory-opus-anthropic",  # new deployment name
    max_tokens=1024,
    messages=[{"role": "user", "content": "Hello!"}],
)
```

The old deployment stays in place until requests have shifted to the new one.